**Which features does the first part of the advanced MCP course teach?**

*A colleague told me that the opening section of Claude Academy's advanced Model Context Protocol course is only about sampling. Is that right? I was hoping for something on roots.*

Your colleague has only part of it. In "Model Context Protocol: Advanced Topics", the "Core MCP features" section covers three topics: sampling, log and progress notifications, and roots. Every topic lesson is followed by a walkthrough lesson of its own, so the section has six lessons in this order:

- "Sampling"
- "Sampling walkthrough"
- "Log and progress notifications"
- "Notifications walkthrough"
- "Roots"
- "Roots walkthrough"

Sampling comes first, which may explain the mix-up. For roots, go to the last pair, "Roots" and "Roots walkthrough".